The Probe SDK 5-Minute Preflight Runbook is a checklist stored at `skills/probe-sdk/RUNBOOK.md` in the partner-built Zoom plugin, which lives in Anthropic's knowledge-work-plugins GitHub repository. Its intended moment of use is before deep debugging of a Zoom Probe SDK integration. The runbook calls itself an operational convention that is recommended, and it states that it is not a required skill file. The entrypoint of the skill is `SKILL.md`.